**Generative AI and the foundations of Claude**

Generative AI is artificial intelligence that creates new content. The word "generative" marks the line between this kind of system and other types of AI, which only analyze what already exists. An analyzing system examines existing material, while a generative system can produce material that was not there before.

Claude belongs on the generative side of that line. It is a large language model, a term usually shortened to LLM.

No single development produced large language models like Claude. They became possible through a technological journey with three kinds of ingredients:

- **Algorithmic breakthroughs.** The transformer architecture is an example of such a breakthrough, and it helped make LLMs like Claude possible.
- **Vast training datasets.** The scale of the data used in training is part of the foundation.
- **Powerful computing.** Computing power stands alongside algorithms and data as an enabling condition.

The transformer architecture fits under the first heading only. It is an advance in algorithms, so it is neither a dataset nor a form of computing power. An account of Claude's origins that names the transformer and stops there covers one of the three ingredients and omits the training data and the computing.

These ideas sit at different levels. "Generative AI" describes what a system does, which is to create new content. "Large language model" names the kind of system that Claude is. Algorithms, data and computing explain what made that kind of system possible.